An operations lead at a game studio wants to know whether a Slack workspace's model choice was set on that workspace or handed down from company-wide defaults. So far she has been guessing by comparing workspaces side by side.

List Slack Workspaces, the beta Claude Tag method of the Claude API (`GET /v1/organizations/claude_tag/slack_workspaces`), answers this through each workspace's `sources` object. It has the same six keys as `settings`: `enabled`, `environment_id`, `guest_policy`, `instructions`, `model` and `reply_mode`. Each key names the settings level that the value comes from, in a shape like this:

```json
{"slack_channel_id": "slack_channel_id", "type": "slack_channel"}
```

Other types include `slack_workspace` and `slack_default`. `sources.instructions` is an array of such objects, broadest level first, while each of the other five is a single object or null. She should pass `include_inherited=true`, which makes every member of `sources` name a level, and then read `sources.model.type`.